**How many round trips does a code execution request take?**

I'm sketching the control flow for a service on the Messages API. If Claude writes and runs Python with code execution, can I count on one request giving me the final answer every time?

**Answer:** Usually, but not always. Code execution is a server tool that runs on Anthropic's infrastructure, so your code sends one request and typically gets back the finished answer. The exception is a long-running turn, which the API can pause. A paused response has a `stop_reason` of `pause_turn`. Have your service check `stop_reason`, and when it sees `pause_turn`, send the response's content back as an assistant message with the same tools so that Claude continues.